On Microsoft Foundry, Amazon Bedrock and Google Cloud's Agent Platform, a skill or command that asks for a model family by its short name follows the version of that family that the session uses. This behavior dates from Claude Code 2.1.354. It covers three family names, `opus`, `sonnet` and `haiku`, when one of them is the value of `model` in the skill or command, as here:

```
model: sonnet
```